Two colleagues need different things from the same MCP server. Omar Musa writes a pipeline step that must call the server, get a single JSON result and pass or fail. Anita Pillai wants to walk through a workflow with several steps, where the server asks a question midway.

Both tools come in `@modelcontextprotocol/inspector`. Omar should use `mcp-inspector --cli`: it connects, executes one `--method`, disconnects, and remembers nothing from one run to the next. That suits CI assertions and one JSON blob per run.

Anita should use the experimental `mcpdo` client. It connects once and a daemon holds her named connections, so many commands share one session. That makes it the better fit for exploring a server, for tool use by an agent, and for multi-step flows involving tasks, subscriptions or elicitation (a server asking the user for input).